**Troubleshooting subagent surprises in Claude Code**

**Typing `@agent-code-reviewer` brings up files, not agents.**
This is expected. The manually typed form, `@agent-<name>` for local subagents or `@agent-my-plugin:code-reviewer` for a plugin subagent, shows file matches in the typeahead while you type. Submit the message and the agent mention resolves.

**A Desktop session behaves like one subagent from start to finish.**
Check how the session began. In a local Desktop session, selecting a user-level subagent with `@` before the first message applies that subagent's system prompt and tool restrictions to the whole session.

**A warning about subagent descriptions appears at startup.**
The `description` fields of your subagents add up to more than 15,000 tokens. No subagent has been dropped, since Claude Code loads them all despite the warning. Shorten the descriptions.

**The default Claude Code system prompt is gone after using `--agent`.**
The `--agent` flag runs the whole session as the named subagent. For a custom subagent, its system prompt fully replaces the default one, matching the effect of `--system-prompt`, unless the agent's prompt is empty.

**`CLAUDE.md` loads even though the agent sets `omitClaudeMd`.**
When the session itself runs as the agent, `CLAUDE.md` files and project memory still come in through the normal message flow, whatever that field says.

**A `-p` run has no git status snapshot.**
Combining `-p` with a custom agent that has its own prompt starts the session without the snapshot.